**Q: Am I right that the client communication log in the legal-clinic plugin is meant to help when a case changes hands and to show supervisors when something's slipping?**

Yes, both purposes appear in the `client-comms/` README of Anthropic's Claude for Law School Clinics plugin (`legal-clinic`, in the anthropics/claude-for-legal repository). On handoff, it says the incoming student can read the log and know the client's story without re-interviewing the client. That matters in clinics, where students turn over every semester. On supervision, the README calls the benefit "pattern visibility" and gives a concrete example: five voicemails unreturned over six weeks is a supervision flag. A dated record of each contact in the case's `log.md` makes that kind of pattern visible.